An agency account director told Claude, in her project-setup instructions, to check things properly first. Projects still get created with nobody assigned, and she wonders why her warning had no effect.

Ambiguous language is one of the common causes that Anthropic's "The Complete Guide to Building Skills for Claude" gives for a skill that loads while Claude doesn't follow its instructions. The guide contrasts a vague line with an explicit checklist:

```
# Bad
Make sure to validate things properly

# Good
CRITICAL: Before calling create_project, verify:
- Project name is non-empty
- At least one team member assigned
- Start date is not in the past
```

The bad version never says what to check or when. The good version names the moment, before `create_project` is called, and lists three concrete conditions. The director replaces her sentence in SKILL.md, the skill's main file, with a list of this kind.